**Q: My understanding is that the Claude Enterprise switch from Standard/Premium to usage-based seats is invisible, so I wasn't planning to tell staff anything. Is that right?**

Not quite, and two things are worth announcing. First, there will be a disruption at the time of transition: people may be unable to access Claude while Anthropic is moving your organization to the new consumption model. Second, once the migration is complete, everyone should log out and log back in. That includes the Primary Owner, Owners and regular Users alike. Signing in again refreshes the experience and makes sure legacy settings are not left cached.